Claude Tag does not leave running sessions unaware of a new attachment. After a request attaches a Bundle, a named set of access such as connectors, repositories or plugins, Claude Tag tells the sessions running in that Slack channel or workspace that their access changed. This holds for channel requests and workspace requests alike. Both are made with the Claude Tag API, which is in beta and available to Claude Enterprise organizations only.